**What are these `span.` events in my session log? They don't seem to contain any agent replies.**

They are observability markers. In Claude Managed Agents (beta), span events wrap activity so that you can track timing and usage; response content comes in `agent.message` events instead.

Two of them bracket a model inference call. `span.model_request_start` tells you the call has started, and `span.model_request_end` tells you it has completed. Token counts are on the closing event, in `model_usage`. That field is named `modelUsage` in Java and PHP, and `ModelUsage` in C# and Go. For the session's cumulative totals, as opposed to one call's counts, read the `session.usage` event.